Brand voice in marketing, reporting standards in finance and methodology in research have something in common: each is an established practice that a team wants applied consistently. All three can be documented with Claude's help so that AI-assisted work follows them. This is the same approach legal teams take when they have Claude capture their contract review practices in a standards guide for a Claude Project.